**The `user.message` event**

`user.message` is an event type returned by List Events, the Claude Managed Agents beta endpoint for a session's events. It holds a message from the user. A returned event has an `id`, a `type` of `"user.message"`, a `processed_at` timestamp, and a `content` array of blocks:

```json
{
  "id": "sevt_011CZkZGPp1iBcp4kaQSihUm",
  "content": [{"text": "Where is my order #1234?", "type": "text"}],
  "type": "user.message",
  "processed_at": "2026-03-15T10:00:00Z"
}
```

The words themselves are in the `text` field of the text block.